A two-person team behind a library catalog app has one tool that both searches and edits book records. Their workaround is a long paragraph in the tool's description listing which operations only read data and which change it. They hope this is enough for their MCP connector, the server that exposes their tools to Claude, to be accepted into Anthropic's directory.

It isn't enough. Documenting safe versus unsafe operations within one tool's description doesn't satisfy Anthropic's connector review, because the operations must be in separate tools. The team has to split the catch-all tool into a read-only tool and one or more write tools.

Ideally, they split the write operations further by action type: create, update, and delete. For the catalog, that could mean four tools: one that searches records, one that adds a book, one that edits a record, and one that removes it.